**Does the business-pulse report always come out with the same layout and length?**

The layout is fixed, and the length varies. The business-pulse skill in Anthropic's small-business plugin tells Claude to compose its output with the exact template in `reference/output_template.md`. Only sections backed by real data are included, so a connector that wasn't available gets no header. Depth then follows the context of the request. An owner who casually asks "how are we doing" receives a fuller report, while one who asks for a "quick snapshot before a call" receives a tighter one.